**A resuming `thread.toolRunner()` runs earlier tool calls**

`thread.toolRunner()`, on a beta message thread in the Anthropic TypeScript SDK, does extra work when it resumes a turn: it also runs the tool calls made earlier in that turn. Those calls don't appear in the message it yields, and they run even after a `break`. The exception is calls that were in the `deferredToolCalls` of an earlier runner on the same thread, as they are with `runToolsEagerly`. To pick which calls run, finish the turn with `thread.send()` and answer its calls in `thread.messages` yourself.